Before approving a pull request, a reviewer at a construction-bid drafting company notices that it clears a contractor's qualified status on Claude Platform first and reroutes that contractor's traffic in a later job. The order is backwards.

The status is the zero data retention (ZDR) eligibility mark, stored under `efs_edc_20261119` in `policy_attestations` on the end customer's user profile. Taking it away has two steps. Step one is to stop sending the contractor's requests with ZDR, because removing the mark has no effect on how requests are sent. Step two is to update the profile with `POST /v1/user_profiles/{id}`, setting `efs_edc_20261119` to `null` and sending the `platform-efs-attestation-2026-11-05` beta that was used for marking.

The reviewer should also ask whether this contractor has Enterprise Frontier Safeguards through the company. If so, step two is skipped and the mark stays.